# Setup checklist: connecting an agency directory to Claude for Government with SCIM

SCIM provisioning lets an identity provider push users and groups to Claude for Government. The tenant administrator does all of the Claude-side setup on the Identity and access page, and Anthropic doesn't need to act.

**Before starting**

- Make sure the tenant has at least one verified domain. A SCIM token can't be generated until it does.
- Decide which address the provider will send as the primary SCIM email. It should be the address each person signs in with. If a new directory entry carries a different address, a second account is created once a provisioning rule (a rule that places directory users in an organization by group) places it. A later deactivation in the directory then misses the account the person really uses.

**Two values to carry over**

| Value in Claude for Government | Purpose | Field in the identity provider |
|---|---|---|
| **SCIM base URL** | Address that receives user and group updates | *Tenant URL* in Microsoft Entra, *SCIM connector base URL* in Okta |
| **SCIM secret token** | Bearer token the provider authenticates with | *Secret Token* or its equivalent |

**Steps**

1. Paste the **SCIM base URL** into the provider's provisioning settings.
2. Click **Generate token**.
3. Copy the token into the provider's token field before clicking Done.

Step 3 can't be postponed, since the full token value is shown only once, immediately after creation. The token table later shows just the last few characters of each token. An administrator who has lost the value generates a new token and revokes the old one.